Lucía runs the infrastructure for a recipe-planning assistant. The storage holding its conversation transcripts keeps growing, although she has seen old transcript files vanish from the servers' local disks and assumed the remote copies went too.

Two separate mechanisms are at work in the Claude Agent SDK for TypeScript. Local-disk transcripts under `CLAUDE_CONFIG_DIR` are swept by the CLI's `cleanupPeriodDays` setting, independently of anything else. The remote copies live in a `SessionStore`, the adapter that stores session transcripts in a backend such as S3, Redis or Postgres. The SDK never deletes from that store unless the application calls `deleteSession()` and the store implements `delete()`. Both conditions must hold.

Retention in the store is the operator's responsibility. Lucía can implement a TTL (an expiry time), lifecycle policies or scheduled cleanup, set according to whatever compliance requirements apply to her.